**Q: I just made a fresh environment for our Claude Tag sessions. I assume it has zero network access until I add package registries by hand?**

No, a new environment isn't empty. Its network access level defaults to **Limited access**, and that level already covers a documented set of package registries and developer hosts. A registry you need may be reachable before you add anything, so check that set first.

The level is an admin setting. An admin changes it from the **Cloud environments** page in admin settings at https://claude.ai/admin-settings. In an Anthropic-hosted environment, this setting is one of the layers that decide which hosts a Claude Tag channel session can reach, and a request that only this layer allows goes out without credentials.